**Q: Where's the IP list for Claude's hosted browsers?**

Anthropic publishes it at https://claude.com/.well-known/sail. Look for the addresses listed under Claude-Agent, which is also the name of the token these browsers add to their User-Agent header. Those addresses are the origin of agentic browser traffic, meaning requests from a browser hosted by Anthropic that some Claude products, including Claude Duet, use to complete tasks at a user's direction. The list is not fixed: the addresses may change over time. For that reason Anthropic recommends refreshing your rules from the file automatically instead of hardcoding what you see there today.